**Letter to a new solutions architect about Claude data residency**

Welcome aboard. Developers will often ask you, "Can I control where Claude runs?", and I suggest splitting that question before answering it. Data residency on Claude Platform consists of two independent settings. Inference geo places model inference, one request at a time. Workspace geo places data at rest and endpoint processing. Someone who sends `inference_geo: "us"` has chosen the first and has not touched the second.

Next, find out how they reach Claude. The `inference_geo` parameter, supported on Claude 4.6 and later models, works on the first-party Claude API, on Claude Platform on AWS and on Claude Models on Google Cloud (Anthropic managed). The data residency feature is stable on all three. The parameter is not applicable on Amazon Bedrock, on Claude Models on Google Cloud (Google managed) or on Claude in Microsoft Foundry, and callers of the OpenAI SDK compatibility endpoint cannot use it.

Foundry users still have an option. When their deployment is hosted on Azure, the US Data Zone Standard deployment type keeps inference within the United States.

Teams building on Claude Managed Agents tend to ask about storage. Managed Agents respects the workspace geo configured in the Claude Console. Claude Platform on AWS is a special case: workspace geo is not configurable there, and Managed Agents sessions run with workspace geo `"us"`.

Zero data retention (ZDR) comes up too. Data residency is eligible for ZDR, but give the qualification in the same breath: restrictions apply to Covered Models.